**Who skips the Google settings step, and who asks first**

Two groups handle this part of Enterprise Frontier Safeguards (EFS) setup on Google Cloud differently from everyone else. Platforms that linked only new projects have nothing to do, because nothing was ever switched on. Platforms in the Cyber Verification Program need a conversation with their Anthropic account team before they touch anything. The settings in question are Google's data retention and data sharing for Claude models, which must be off in each linked project before the platform enrolls in EFS, a beta feature that Google Cloud labels Preview.